**What the Zoom Meeting SDK Preflight Runbook Covers**

Anthropic's knowledge-work-plugins repository includes a partner-built Zoom plugin for Claude, which helps plan, build and debug Zoom integrations. One of its files, `skills/meeting-sdk/RUNBOOK.md`, is titled the Meeting SDK 5-Minute Preflight Runbook. It is a checklist to run before deep debugging begins, and its purpose is to catch high-frequency Meeting SDK failures quickly. The file describes its own status modestly: it is a recommended operational convention and not a required skill file. The standard entrypoint for an agent skill is `SKILL.md`.

The runbook contains a guardrail for choosing between two Zoom SDKs. The Meeting SDK is the choice for embedding Zoom meeting experiences in an application. The Video SDK is the choice when the goal is a fully custom video UX.

A web project on the Meeting SDK uses one of two integration modes, and the first numbered check in the runbook is to confirm which one. Web Client View is the CDN mode, which works through the global `ZoomMtg`. Web Component View is the npm mode, which works through `ZoomMtgEmbedded`. The runbook warns against mixing APIs between the two modes.

Those two names return in the runbook's definition of a minimum viable product. A Meeting SDK MVP has two required parts: a signature endpoint, and a frontend join performed through either `ZoomMtg` or `ZoomMtgEmbedded`.